Match recaps for amateur soccer leagues come from a service whose workspaces were set up at different times by different people. The new platform lead must sort out which ones can take the customer protections as they stand.

For Enterprise Frontier Safeguards (EFS) on Claude Platform, she can sort them by type:

1. A workspace linked to one customer follows the rules for linked workspaces.
2. A workspace on Legacy zero data retention (Legacy ZDR) can't have EFS turned on, so she creates a new workspace.
3. The Default Workspace is excluded from turning on EFS in place.
4. Any other existing workspace can have EFS turned on.

For a workspace in the last group that carries traffic, she first gets the leagues' user profiles approved, sends their IDs, and moves other traffic out.